**Reviewer's checklist for a datapack-builder workbook**

This checklist follows the standards that the datapack-builder skill, in Anthropic's Investment Banking plugin, sets for Claude when it builds a financial data pack in Excel. According to the skill, failing any of its critical success factors makes the deliverable unusable.

**Accuracy, held to zero tolerance for errors**
- Can every number be traced to its source document with a page reference?
- Have subtotals and totals been cross-checked for internal consistency?
- Does the balance sheet satisfy Assets = Liabilities + Equity?
- Does cash flow tie to the changes in the balance sheet?

**Formulas (Rule 6)**
- Is every subtotal, total, ratio and derived metric a formula? A hardcoded calculated value breaks the rule, which exists to ensure accuracy and allow dynamic updates.

**Percentages (Rule 3)**
- Do margin, growth, yield, return, utilization and occupancy figures use `0.0%`? A margin should display as 15.0% and not as 0.15.

**Years (Rule 4)**
- Are years in text or custom format? A header reading 2,024 shows that a comma was inserted. Correct forms look like 2022, 2023A and 2024E.

**Layout**
- Are headers bold and left-aligned, and are numbers right-aligned?
- Are sub-items indented by 2 spaces?
- Is there a single underline above subtotals and a double underline below final totals?
- Are panes frozen on row and column headers?
- Is one font used consistently, typically Calibri or Arial 11pt?
- Are borders minimal, appearing only where structurally needed?

**Items that should be absent**
- The workbook should have no borders around every cell, no mix of fonts or font sizes, no excessive decoration, and no charts unless they were specifically requested.